A technical program manager designing an automated pipeline must decide which steps go to ordinary code, which go to an AI model and which stay with people.

Caylent made this division deliberately in Caylent Accelerate, its agentic delivery system for work such as database migration on AWS. The team stated the rule in Anthropic's case study: "Deterministic scripts handle precision tasks. Claude handles everything requiring reasoning, judgment, or language, which is most of the work."

That gives three roles. Deterministic scripts, which produce the same output for the same input, take the precision tasks. Claude agents take the largest share, which in database modernization includes translating active objects into the target dialect, testing them and turning results into an assessment. Caylent's engineers remain in the process to validate edge cases and the final output.